**Simultaneous editing with Claude in Google files**

Live editing lets a user and Claude work in the same Google Docs, Sheets, or Slides file at the same time. Before each change, Claude re-reads the file's current content. In a busy file, the user should still check the result. The pane that shows the file works on Claude on the web in Chrome and on Claude Desktop with the built-in browser turned on.